**Speaking with Claude without holding a button**

In a quiet room, a person using Claude's voice mode (spoken conversations with Claude) can just start talking. Claude keeps listening the whole time and replies once a thought is complete, allowing for natural pauses along the way. Should a reply begin too early, resuming speech is enough to make Claude stop and listen. This continuous listening works best where there is little noise. It is the default in voice mode and is named hands-free mode.